A logistics planner has several software agents booking trucks, warehouse slots and drivers. She checks each agent's decisions and finds them reasonable one by one, yet she wonders whether the group as a whole could still go wrong. She wants to read something that treats the group as the unit of failure.

Anthropic's piece "The political economy of multi-agent governance" addresses this question. Its claim is that groups of AI agents can fail together even when each one acts sensibly, so her one-by-one check does not settle the matter. The piece looks at five classic failures of collective action, and Anthropic says it observed four of the five in its own systems. It then tests potential mitigations, which it draws from the history of "multi-human systems." The mitigations are described as potential ones under test.